**Q: I'm new to administering Claude Enterprise. I assumed the Compliance API's Purview label feature only handles Office documents like Word and Excel, and that PDFs are left out. Is that right?**

No, PDFs are included. In the beta that Anthropic announced on Dec 9, 2026, the Compliance API shows Microsoft Purview sensitivity labels for four file types: Word, Excel, PowerPoint, and PDF. It applies to files that members of the organization upload, whether they upload them to a chat or to a project. A sensitivity label is a marking such as Confidential that comes from the file itself. The feature is in beta and is available to eligible Claude Enterprise organizations.